**Design note: selecting a Claude model by measurement**

*Method.* The model for a prompt is chosen with an eval, a set of cases whose expected answers a person writes before any model runs. The accuracy floor, meaning the share of cases a model must get right to ship, is fixed first and derived from what a wrong answer would cost. All models then see identical cases. Those below the floor are removed, and the survivor with the lowest cost per completed task is selected. That figure is the cost of all calls in the run divided by the tasks completed.

*Why accuracy comes before price.* A model that misses the floor cannot be shipped, however little it costs. The method has no built-in preference for the cheapest model: when a task is hard enough that only the most capable Claude model clears the floor, that model is the right one.

*Cost inputs.* Token counts are read from the `usage` block of each Messages API response. As an illustration, take a Claude Sonnet 5 call reporting `input_tokens` of 780 and `output_tokens` of 41. At the August 2026 rates of $2 and $10 per million tokens, the input came to $0.0016 and the output to $0.0004, about $0.0020 altogether. Current rates are on Claude's pricing page.

*Running the eval cheaply.* No user waits for eval results, so the requests can go through the Batch API, which handles them asynchronously and charges half price on input and output tokens for the same models. The comparison must then price all models at batch rates or all at standard rates.